PR Steward, the Claude Code feature for GitHub pull requests, requires Claude Code 2.1.317 or newer on the self-hosted runners it would run on. When the runners fall short, it comments `PR Steward hasn't started: the self-hosted runners it would run on need Claude Code 2.1.317 or newer`. Ask whoever runs your self-hosted environment to update its runners, and comment `@claude steward` on the pull request once that's done.